A blank panel with no error message is what the Zoom client shows when a Zoom App's domain has not been whitelisted. The Zoom plugin's zoom-apps-sdk skill states that the app cannot load in Zoom until that domain is on the list. The setting is in Zoom Marketplace: the app's Feature tab has a Zoom App area containing Add Allow List. A production app enters its own domain there (the skill's example is `yourdomain.com`), while a development setup enters its ngrok domain, like `xxxxx.ngrok.io`.